A ChatGPT user who wants a skill to apply across all sessions pastes its content into Custom Instructions, found under Settings → Customize ChatGPT. One who wants it confined to a particular workflow uploads it as a knowledge file in a Project. Adding the content to a Custom GPT's configuration is a third option. These are the ChatGPT directions given in the README for the markdown skills of the S&P Global Plugin.